A school timetabling assistant on `claude-opus-5-6` launches a schedule solver that runs for minutes. The application answers the call with a `tool_result` marked `status: "running"`, and Claude's next response contains a call the developer never wrote a handler for:

```json
{ "type": "tool_use", "id": "toolu_02", "name": "wait", "input": {} }
```

Should the application reply to it straight away?

It shouldn't. This is the wait tool of async tools on the Claude Messages API, declared in `tools` as `{ "type": "wait_20261101", "name": "wait" }`. Claude calls it when it has nothing else to do or say until a result arrives. The application answers that call, so the waiting happens on the application's side: it leaves `toolu_02` unanswered until the solver finishes. Throughout that pause no request is open, and the API holds no connection. When the timetable is ready, the next request carries a result for `wait` and the solver's outcome.